Eight stages mark how far a deal has progressed. It starts at Pre-mandate, moves to Engaged and then Marketing, reaches IOI (indication of interest), and continues through Diligence, Final bids and Signing before ending at Close. That ordered sequence is the stage scale used by the deal-tracker skill, which Anthropic ships in the investment-banking plugin of the anthropics/financial-services repository.